Edits made in Slack or claude.ai don't last on a Terraform-managed Claude Tag channel or workspace (beta API, Claude Enterprise organizations only). For `enabled`, `instructions`, `model`, `environment_id`, and `guest_policy`, the following apply puts declared values back and clears undeclared ones. You can prevent most of these edits, though not all, while the Anthropic provider continues to apply changes. Ask an organization owner to turn on Claude Tag read-only mode.